The owner of an online ceramics shop asks her contractor what kinds of work a back-office assistant could take on, and what it would need to connect to. The contractor points to the reference merchant agent in the anthropics/commerce-agents repository. That agent works with an operator, meaning the person running the business, inside their back office, and it does so over one `MerchantBackend`, defined in `merchant_agent/backend.py`. The `merchant_agent/` prefix is short for `merchant-agent/core/merchant_agent/` in the repository.

Its work is divided into five flows, each of which is a skill in `merchant-agent/skills/`:

- performance-insights
- catalog-listings
- inventory-operations
- pricing-promotions
- marketing-campaigns

The contractor can therefore answer both questions. The list of five flows is the scope to walk through with the owner, and `MerchantBackend` is the single backend that the agent operates over.